**Off, Shadow and Enforcing: the three states of Inference hooks**

Inference hooks in Claude Enterprise run in one of three enforcement states, determined by the **Enforce verdicts** switch and the **Mode** setting.

* **Off:** **Enforce verdicts** is off. The AI security server that issues verdicts is never contacted, and nothing is inspected.
* **Shadow:** **Enforce verdicts** is on and **Mode** is **Shadow mode**. The server receives the selected content and returns verdicts, but a deny blocks nothing.
* **Enforcing:** **Enforce verdicts** is on and **Mode** is **Allow the request** or **Block the request**. A deny blocks the request.